**Seeing tool arguments while Claude writes them**

When Claude drafts a long document as the argument of a tool call, a Python application using the beta tool runner in streaming mode can receive that argument progressively during generation. The behavior is chosen per tool, at the point of declaration, and the trade-off is that the Claude API no longer checks the input on the server side. The declaration that requests it is `@beta_tool(eager_input_streaming=True)`.

```python
@beta_tool(eager_input_streaming=True)
def write_file(path: str, contents: str) -> str:
    """Write text to a file at the given path."""
    ...
```